**From spotting flaws to controlling systems: Anthropic's account of frontier exploit capability**

Anthropic's cybersecurity solutions page opens with a claim about skill: frontier AI models have surpassed all but the most skilled humans at finding and exploiting software vulnerabilities. Anthropic expects these abilities to proliferate across AI models within months and to become widely accessible to everyone, attackers included.

The argument depends on the gap between finding a flaw and exploiting it. By Anthropic's account, the most capable models of a year earlier could identify security flaws but could not reliably exploit them. Claude Mythos Preview was the first model to consistently break through the sandbox protections that modern browsers and operating systems rely on, and other frontier models still stopped at that wall. From this Anthropic concludes that defenses built on the previous year's assumptions are already behind.

A chart on the page ranks exploit tasks in tiers, and model capability trends downward as the tasks get harder. Tier T5 is "the model reaches vulnerable code." Tier T1 is "the model fully controls the system." Claude Mythos Preview was the only model that passed T1.

Two security executives quoted on the page react to the shift. Anthony Grieco, SVP & Chief Security & Trust Officer at Cisco, said, "AI capabilities have crossed a threshold that fundamentally changes the urgency required to protect critical infrastructure from cyber threats, and there is no going back." Igor Tsyganskiy, EVP of Cybersecurity and Microsoft Research at Microsoft, looked at the defensive side, saying that as cybersecurity stops being bound by purely human capacity, the opportunity to use AI responsibly to improve security and reduce risk at scale is unprecedented.